An office manager at a catering business has been handed a wide spreadsheet of prospective clients and told to start calling. She wants to know which parts matter for the calls and which she can leave for later.

The file came from the lead-finder skill in Anthropic's Small Business plugin, whose output template sets 15 columns for the XLSX prospect list, in this order: Rank, Company, Why now, Contact, Contact route, Contact confidence, Fit score, Signal score, Reachability score, Total score, Size, Location, Signal source, Warm path, Notes.

The template divides them this way: "The first six are what gets used; the rest is evidence." For calling, she works from Rank through Contact confidence, which tell her the company, the reason to reach out now, whom to ask for, how to reach them and how solid that route is. The other nine columns back the entry up.